**`client.beta.messages.tool_runner` with server-side compaction (Ruby)**

`client.beta.messages.tool_runner` creates a tool runner in the Claude Ruby SDK. For API version `2026-10-21`, it compacts automatically when given the `compact-2026-01-12` beta and a compaction edit, so the API summarizes the conversation at a token threshold.

```ruby
runner = client.beta.messages.tool_runner(
  # ...
  betas: ["compact-2026-01-12"],
  context_management: {
    edits: [{type: :compact_20260112, trigger: {type: :input_tokens, value: 100_000}}]
  }
)
```

`value` succeeds the old `context_token_threshold`, and it must be 50,000 tokens or more.